# Exercise with solutions: which results get a `browser_state` block?

You maintain an executor for Claude's browser use tool (`browser_toolset_20260801`). A `browser_state` block reports open tabs in `tabs` and side effects in `state_changes`. One tab, `tab-1`, is open and active. Decide what each result contains.

**Turn 1 (batch):** (a) `left_click` on `ref_5` makes the page open `tab-2`, and your executor keeps `tab-1` active; (b) `read_page` changes nothing; (c) `list_tabs`.

**Turn 2:** (d) a click opens `tab-3`, starts a download, then fails.

**Turn 3:** (e) `read_page` succeeds while the download is still running.

## Solutions

**(a)** The change happened in this call, so the block goes here and not at the end of the batch. The `tool_result` has `"toolset_name": "browser"`, text such as `Clicked element ref_5.`, both tabs with `"active": true` on `tab-1`, and:

```json
"state_changes": [{ "type": "tab_opened", "tab_id": "tab-2" }]
```

**(b)** A block is optional. On members other than `new_tab`, `switch_tab`, `close_tab` and `list_tabs`, it is called for when the tab set, the active tab, a title or a URL changed, or when `state_changes` exist. If you send one anyway, `tabs` must list both tabs.

**(c)** A block is required. Each successful tab-management result has its own, even though (a) reported the same state earlier in the turn.

**(d)** Return error text with `is_error: true` and no block. Neither the tab nor the download can be reported here.

**(e)** Send the page text and a block listing all three tabs. The download's `download_started` entry is carried over into `state_changes`. No `tab_opened` entry is sent for `tab-3`, which surfaces only through the inventory.